**Q: So I've got the Claude Tag gateway sample running, but I have no idea what my agent's ID is. How do I find it, and is there anything to watch out for?**

Let the agent make a request. In the Claude Tag custom gateway sample (anthropics/claude-tag-wif-gateway-sample), an unknown agent's first request is rejected with 403, but the authorization log records the subject of every request whose token verified, including requests rejected as unmapped. The full subject will be there.

Check it before using it, because the log can also show agents of other organizations. Compare the subject with the Subject prefix in the **Connect a gateway** dialog of Claude Tag admin settings, and copy it into `config.yaml` only if it starts with that prefix. Check subjects you pinned earlier the same way and remove any that do not match.